**Q: HubSpot fills in the time for me when I create a call or a task, so I can skip it, right?**

No, you have to send it. The `hs_timestamp` property is required when you create any HubSpot engagement record, whether it is a call, email, meeting, note or task. That rule comes from the HubSpot CRM API reference in the `hubspot` plugin of `anthropics/claude-tag-plugins`. Two formats are accepted for the value: an ISO-8601 date-time, or epoch milliseconds. A task created with `POST /crm/v3/objects/tasks` and an ISO-8601 value would carry this body:

```json
{
  "properties": {
    "hs_task_subject": "Send the proposal",
    "hs_timestamp": "2025-03-04T15:00:00Z"
  }
}
```